The top-level `type` field of a Claude Managed Agents webhook payload holds just the string `"event"`, which does not say what happened. A second field with the same name sits inside the `data` object. That one, `data.type`, gives the specific event kind and is the field a handler should switch on. An abridged payload shows both:

```json
{
  "type": "event",
  "data": {
    "type": "session.status_idled"
  }
}
```